A weekly report on Claude Code adoption takes a separate query for each of the seven days, because the Claude Code Analytics API, an Admin API endpoint, returns metrics for one day at a time. The day is a UTC calendar date such as `2025-09-08`, in YYYY-MM-DD form, and every request to `/v1/organizations/usage_report/claude_code` must supply it. The required string parameter that carries this date is `starting_at`.

```bash
for day in 2025-09-08 2025-09-09; do
  curl "https://api.anthropic.com/v1/organizations/usage_report/claude_code?starting_at=$day" \
    -H "anthropic-version: 2026-10-21" \
    -H "x-api-key: $ANTHROPIC_ADMIN_KEY"
done
```